Months after a feature shipped, a program manager is asked who requested it, what the AI agent contributed and who signed off. She would like one place to look. Anthropic's AI-native SDLC playbook, a guide to the software development lifecycle (SDLC), builds that record into the process through committed artifacts. Each stage ends by writing an artifact to version control, and the next stage begins by reading it. The artifacts include `intent.md`, `spec.md`, `plan.md`, the diff and its tests, the PR (pull request) with its review findings, and the incident record. Because every stage leaves a commit, the playbook says the chain of commits is also the audit trail: "who asked for what, what the agent produced, and who approved it." On a team that works this way, she follows the commits from intent onward to answer the question.